A cloud administrator runs Claude Code for his team on Amazon Bedrock and centrally maintains the list of models that developers may use. The team has also added prompt and agent hooks, and he wants to know whether those hooks use the same regions as his list.

They do under specific conditions, as of Claude Code 2.1.359, released January 5, 2027. That version changed prompt and agent hooks on Amazon Bedrock to stay in the regions of a managed `availableModels` list when `availableModelsMatch` is `"exact"`.

He has three things to confirm: the sessions run on Amazon Bedrock, the `availableModels` list is a managed one, and `availableModelsMatch` has the value `"exact"`. With all three in place, both hook types keep to the list's regions. The change was tied to the `"exact"` value, so that is the one he needs to set.